**Q: I get a trust prompt when I launch `claude` in my terminal, but never in my `claude -p` scripts. What about VS Code? Where does this prompt actually show up?**

Claude Code shows the workspace trust dialog, the prompt asking whether you trust a folder, in interactive terminal sessions. It doesn't show the dialog in `claude -p` sessions or in SDK sessions, so what you see in your scripts is normal.

The Claude Code VS Code extension does ask. Before it starts a session, it requests the same trust in a dialog titled `Trust this folder in Claude Code?`.